Four fields make up a Zod-validated tool for Claude in the Anthropic TypeScript SDK: `name`, `description`, `inputSchema` holding a Zod schema, and an async `run` that produces the tool result. With Zod at version 3.25.0 or newer, pass those fields to `betaZodTool`, and the tool is ready for the SDK's beta tool runner.

```typescript
import { betaZodTool } from "@anthropic-ai/sdk/helpers/beta/zod";
import { z } from "zod";

const getWeatherTool = betaZodTool({
  name: "get_weather",
  description: "Get the current weather in a given location",
  inputSchema: z.object({
    location: z.string().describe("The city and state, e.g. San Francisco, CA"),
    unit: z.enum(["celsius", "fahrenheit"]).default("fahrenheit").describe("Temperature unit")
  }),
  run: async (input) => JSON.stringify({ temperature: "20°C", condition: "Sunny" })
});
```